A connector tool that only reads data can still be gated in Claude Cowork on Team and Enterprise plans. The exemption for read-only tools depends on the connector annotating them as read-only, and most custom connectors supply no such annotations. All tools on an unannotated connector therefore fall under the organization setting **Allow "Always allow" for connector tools**, which is off by default and decides whether members can skip per-task approval.